**I swapped the card on my Claude Pro plan last week, so the old one is gone and can't be billed anymore, right?**

Not necessarily. On a web-purchased Claude Pro, Max, or Ultra subscription, changing the card makes the new one your default but doesn't delete the old one. The previous card stays saved and usually still appears among your payment methods in Settings > Billing until you remove it. Depending on your account, a saved card may be charged if your default card is declined. If you don't want the old card used, remove it yourself: open the three-dot menu (More actions) next to it and choose "Remove".